**Who issued a browser tool call in the Claude API**

A browser action in the Claude API's beta toolset can be invoked by one of two parties. The model may call it directly, or a server tool may call it on the model's behalf. That distinction is reported on the `tool_use` block, for instance a `BetaBrowserGetPageTextToolUseBlock` or a `BetaBrowserFileUploadToolUseBlock`. The beta Messages reference places it in an optional field named `caller`, typed as `BetaToolUseCaller`.

```
BetaBrowserGetPageTextToolUseBlock
  name: "get_page_text"
  toolset_name: "browser"
  caller: optional BetaToolUseCaller
```